Client Snapshot is the first numbered part of the `/pre-meeting` prep document in Anthropic's Claude for Financial Advisors plugin. The Miller demo, a fictional sample of that document, says that on a real client it is pulled from the advisor's CRM: Redtail, Wealthbox or Salesforce. The sample version lists the household members, the year they became clients, AUM (assets under management), the accounts, the risk profile and upcoming dates.